**Gathering evidence from a laptop with a blank window**

Tomasz supports the staff of a logistics warehouse. A dispatcher's Claude window has come up completely empty, and Tomasz has been photographing the screen with his phone and hunting for log files by hand.

Claude Desktop on third-party (3P) has a diagnostic report that collects the configuration state, application logs, and environment details into one `.zip` file. He creates it on the affected machine itself:

1. Go to **Help → Troubleshooting → Generate Diagnostic Report**.
2. Click **Export to file**.
3. Choose where to save the `.zip` file.

The dispatcher's empty window does not block this. When Claude's window is empty, the same menu item opens the save dialog directly, so Tomasz just picks a location for the file. He should review the files inside the `.zip` before he sends it to his Anthropic representative.